A failed refresh of a vault credential is identified in the Claude API's beta webhooks by the type `vault_credential.refresh_failed`, defined by `BetaWebhookVaultCredentialRefreshFailedEventData`. Creation, archiving and deletion use `vault_credential.created`, `vault_credential.archived` and `vault_credential.deleted`, whose objects are `BetaWebhookVaultCredentialCreatedEventData`, `BetaWebhookVaultCredentialArchivedEventData` and `BetaWebhookVaultCredentialDeletedEventData`. All four give both the credential's ID and the ID of its owning vault, plus the organization, the workspace and a deprecated `id`.

```text
type: "vault_credential.refresh_failed"
organization_id: string
vault_credential_id: string
vault_id: string
workspace_id: string
id: string
```